**How to structure a nonprofit's AI use policy for Claude**

*Our staff survey is back and I'm staring at a blank page. How is the policy organized, and what should it open with?*

In Claude Academy's nonprofit tutorial for Team and Enterprise plans, the admin works through six decisions with the policy's signer, and each decision becomes a short section. The first is purpose: why your organization uses AI, framed around the time it gives staff back. The example for the fictional Riverbend Community Services reads:

> Riverbend uses AI tools to give staff time back for the work only people can do. This policy exists so everyone knows what's encouraged, what's off-limits, and who to ask when something is unclear.

Adapt that wording for your organization.